**Pagination of `GET /v1/organizations/webhooks`**

`GET /v1/organizations/webhooks` lists organization webhook endpoints (Claude API, beta) in pages of up to 20 by default. The `limit` parameter raises the page size to as many as 100. When a response has `has_more` set to `true`, take its `last_id` and send it as `after_id` to fetch the next page. An organization with no endpoints gets an empty list:

```json
{
  "data": [],
  "has_more": false
}
```